A colleague rejects Amara's firewall pull request with a single comment: "This is an outbound rule, so why did you copy the list marked inbound?" Amara is connecting Claude to a seed supplier's stock tools, and the company's packet filter matches numeric addresses only.

Her pull request is correct. For an MCP tunnel in Claude Enterprise, a network that filters by IP address allows outbound TCP 443 to the ranges that Anthropic's IP addresses page lists as inbound. The rule's direction is outbound because the tunnel stack opens the connections, and the stack needs no inbound firewall rules.

These ranges cover the connections to Anthropic: the tunnel client's relay connections and the setup component's requests to `api.anthropic.com`. The guidance does not extend to the registry, cosign or the supplier's own MCP servers, which are separate destinations.